# Worked example: a second /chronology run on an in-house matter

This hypothetical walk-through applies the /chronology skill of the litigation-legal plugin, from Anthropic's GitHub repository anthropics/claude-for-legal. An in-house lawyer already has a `chronology.md` for a matter and runs the skill again in `--matter` mode after more documents arrive.

**Privilege posture.** The skill's Step 0 gate makes the lawyer choose a privilege posture. Each entry's `priv` flag records a first-pass classification and nothing more. The skill does not decide privilege status; the lawyer makes those determinations, guided by the `[SME VERIFY]` flags that mark items needing counsel's judgment.

**The rebuild.** Because a chronology exists, the skill directs Claude to read it, construct a new one from the current sources, and diff the two. The earlier version number is preserved, the new version becomes `v[N+1]`, and a summary of what changed is output.

**The diff.** An event that first appears in the new documents counts as a new event. A meeting already on the timeline that now has an additional supporting email counts as a modified entry, because a source was added to an existing event. Removed entries are the third category; the skill treats them as rare and has Claude note the reason for a removal.

**A missing strategy note.** The lawyer notices that an internal strategy note from `history.md` is absent from the timeline. That is by design. `history.md` is counsel's running log of decisions, updates, procedural milestones and internal strategy notes, whereas `chronology.md` is the advocacy-facing timeline of facts. The files overlap without merging, and they stay separate by default. A lawyer who wants a history event in the chronology can paste it in.